Dot-product similarity is equivalent to cosine similarity on Voyage AI embeddings, since those vectors are normalized to length 1, and it can be computed more quickly. Euclidean distance is a third option and gives rankings identical to cosine similarity. This Python example scores `voyage-4` documents against a query with a dot product:

```python
import numpy as np
import voyageai

vo = voyageai.Client()
documents = ["Sample text 1", "Sample text 2"]
doc_embds = vo.embed(documents, model="voyage-4", input_type="document").embeddings
query_embd = vo.embed(["Sample query"], model="voyage-4", input_type="query").embeddings[0]

similarities = np.dot(doc_embds, query_embd)
print(documents[np.argmax(similarities)])
```